At a small publishing house, the editors treat their AI agent as a catch-all. Whoever is busy throws it a task, and nobody can say what it is responsible for. Twice it has been asked to check a production schedule that it had no means of opening. Omar, the managing editor, wants the confusion to stop.

Claude Academy's course "Building Effective Human-Agent Teams" offers the rule he needs: each member of the team, whether human or agent, gets a defined role along with the right tools for the job. Clear roles are one of the course's four principles of healthy human-agent teams.

Omar applies both halves. He defines the role of each editor and of the agent, then checks that each has the tools the role calls for. If schedule checks belong to the agent, it needs a way to read the schedule.